A retired music teacher named Owen wants to start giving piano lessons from his home. He has one web address in mind but doesn't know whether someone has taken it or how much he would pay. He also suspects a better name exists.

With the Squarespace plugin for Claude, Owen can ask Claude whether a domain is available and what it costs. A domain is the name in a website's address. If his first choice is gone, he can ask Claude for name ideas that fit his business, in this case piano teaching.

Two of the plugin's tools deal with domains: `squarespace_search_domains` and `squarespace_generate_domain_names`. The plugin's listing in the Claude marketplace describes this as finding "a name and a domain for your next idea."